A freelance translator has used AI for a year, with results that swing from excellent to useless, and she cannot say what she does differently on the good days. She wants a structured way to think about her own skill rather than another list of prompt tricks. The Claude Academy course "AI Fluency: Framework and Foundations" teaches such a structure, the AI Fluency Framework. It consists of four core competencies known as the 4Ds: Delegation (deciding what work to do with AI versus independently), Description (communicating effectively with AI), Discernment (evaluating AI outputs and behaviors), and Diligence (ensuring responsible AI collaboration). She can review a bad session against each of the four in turn: was it the wrong task to hand over, an unclear request, an unchecked result, or a lapse in responsibility?